Priya is building a scheduling assistant for a dental office in Python on the Claude API. She gave Claude a tool that reads the current date and time. Her script sends the patient's question, gets one reply and prints it, and some replies contain only a request to run the tool, with no answer for the patient.

A single call is not enough once tools are involved. With tool use on the Claude API, the application needs a loop: call Claude, run whatever tools it asks for, send the results back, and call Claude again. The loop keeps going for as long as Claude keeps requesting tools. A response that asks for no tool is the signal that Claude has its final answer ready, and Priya's code can then stop calling and show that answer to the patient.